**I'm new to this. Once I hook up the AfterShip Post-Purchase plugin for Claude, what can I actually ask about my shipments?**

After your AfterShip data is connected, you can ask about shipments in ordinary chat. The AfterShip Post-Purchase plugin lets you search shipments, review their delivery status and tracking timelines, spot exceptions, and look up specific orders. You might start broadly by asking Claude which shipments show exceptions, then narrow down and ask for the tracking timeline of one of them. If you already know which order you care about, you can ask Claude to look up that order directly.